`allowedMcpServers` is the Claude Code setting that lists approved MCP servers, and its entries can identify a server by URL through `serverUrl`. This example approves a set of deployment servers:

```json
"allowedMcpServers": [
  { "serverUrl": "https://deploy.example.com/*" }
]
```

A list made up entirely of URLs has a side effect. Local MCP servers, meaning those that run as a command on the engineer's machine, are blocked.